To avoid sending HubSpot a post whose date is already behind it, which HubSpot would reject with a validation error, every `scheduledAt` is checked against the current time in UTC before `POST /social/posts` is called. When a date has expired, the owner hears that it has passed and decides whether the post is skipped or rescheduled. This step is one of the instructions that social-content-engine, a skill in the small-business plugin by Anthropic, gives to Claude.